**I thought the spend-limit exception and the rate-limit exception in the Claude SDKs were unrelated types. A reviewer told me to swap my handlers. Why?**

They're related: the class for a specific error code is a subclass of the broader status class, and a class catches its subclasses as well. If `RateLimitError` comes first, it swallows the spend-limit error. Put the narrower class on top, as in this TypeScript `catch` body:

```typescript
if (err instanceof Anthropic.EnforcedSpendLimitReachedError) {
  // monthly spend cap reached
} else if (err instanceof Anthropic.RateLimitError) {
  // any other 429
}
```

Python works the same way, with `anthropic.EnforcedSpendLimitReachedError` ahead of `RateLimitError`. In C#, catch `Anthropic.Models.AnthropicEnforcedSpendLimitReachedException` before `AnthropicRateLimitException`. The rule holds for any error-code class in these three SDKs.